Readings from rooftop weather sensors are what a farm-advice agent needs, and the developer already has a session plus an async function that fetches them. What remains is connecting the two. The session tool runner of Claude Managed Agents does this, executing allowed custom tool calls and sending their results. In Python it comes from the async client, `AsyncAnthropic`:

```python
from anthropic import AsyncAnthropic, beta_async_tool

@beta_async_tool
async def read_sensor(station: str) -> str:
    return "14 C, 3 mm rain"

client = AsyncAnthropic()
runner = client.beta.sessions.events.tool_runner(session.id, tools=[read_sensor], max_idle=None)
```

The session ID is the first argument, and `tools` lists the decorated functions. Calling `runner.until_done()` runs it, as a task started with `group.create_task(runner.until_done())` inside an `asyncio.TaskGroup` (Python 3.11+). The developer's event loop runs alongside, because the runner neither sends confirmations nor shows messages. Use the latest SDK, as an older runner can run a denied call.